# Briefing: Workbench in the Claude Console Becomes Playground

**What changed.** Anthropic renamed the Workbench tool in the Claude Console. Its name is now Playground. The announcement appeared as a changelog entry on claude.com titled "Workbench is now Playground," listed for API accounts.

**Where it is.** Within the Claude Console, Playground sits under the Build section. Someone who knew the tool as Workbench should look for the new name there.

**What it covers.** Anthropic describes the scope of Playground in two parts:

- *Parameters.* A parameter is a setting sent as part of an API request. Playground supports every parameter of the Messages API.
- *Templates.* Playground comes with templates for API features. Anthropic names code execution and web search as examples of the features that have them.

**What it lacked at the announcement.** The same changelog entry records two limits, in these words: "Playground doesn't currently save prompt history or evaluate prompts." The word "currently" ties the statement to the time of the entry. At that point, Playground kept no saved history of the prompts a person had run, and it did not evaluate prompts.

**Summary for a team updating its internal notes.** References to Workbench in the Claude Console should be changed to Playground, under Build. The notes can state that all Messages API parameters are supported, that templates exist for features like web search and code execution, and that saved prompt history and prompt evaluation were absent when the rename was announced.